**We have a TypeScript service and a Rust worker, both calling Claude through the Anthropic SDKs. Can I assume that the request ID has the same name in each?**

No, the names differ, and TypeScript uses two of them. In the TypeScript SDK, a top-level response object exposes the ID as `_request_id`, while an SDK error exposes it as `requestID`. Rust uses one name: `request_id()` works on a top-level response and on an error.

| To read | TypeScript | Rust |
| --- | --- | --- |
| ID on success | `_request_id` | `request_id()` |
| ID on an SDK error | `requestID` | `request_id()` |
| Other response headers | `.withResponse()` | `.with_response()` |

The last row covers headers such as `anthropic-organization-id` and `anthropic-workspace-id`. Under any name, the ID is the value of the `request-id` header that every Claude API response includes.